Two Claude Platform options raise spending instead of reducing it. Paying double the standard token prices buys up to 2.5x more output tokens per second with quality unchanged, and that option is fast mode. The other, as measured by Anthropic on coding, ran at roughly 2.1 times the single model's cost with around 1.4 additional calls per attempt. Its coding gain was small enough to be possible chance, and chart-reading quality fell. This second option is the advisor strategy, a multimodel setup that brings in an advisor model.